Automated provisioning never disables an organization's compliance settings, which control whether the Compliance API is enabled. In the Claude API, the Compliance API is turned off by sending `state` set to `disabled` to the beta Update Compliance Settings endpoint, `POST /v1/organizations/compliance_settings`. That request can be refused with a 400 error if the organization has a feature that requires the Compliance API.